An identity engineer reviewing a rollout wants to know which permissions the app asks for when staff sign in with Google, and whether he can supply his own list instead.

Claude Desktop on 3P exposes this through `inferenceVertexOAuthScopes`, a string key available since version 1.2581.0 and labeled **Google OAuth scopes** in the configuration window. It overrides the OAuth scopes used for in-app Google sign-in, written as a space-separated list. Left empty, the default uses claude.api, or cloud-platform on Vertex AI (now Google Cloud's Agent Platform).

Changing the list has one side effect for remote work. Code sessions over SSH use this sign-in only with Claude Models on Google Cloud and its default scopes. With wider scopes, or on Vertex AI, the token stays on the local computer, and each user runs `gcloud auth application-default login --no-launch-browser` on each Linux or macOS host.